An engineer starting her first oncall week sees an unfamiliar alert. She has two questions: is there a new bug behind it, and has this alert fired before?

With the `claude-tag-oncall` plugin for @Claude in Slack (`anthropics/claude-tag-plugins`), two admin-configured connections supply those answers. Error tracking (Sentry) unlocks new issues first seen in the time window, top regressions per service, and stack traces for following one failing request. That addresses her first question.

Paging and incident tools (PagerDuty, Opsgenie, incident.io) address the second. They show whether an alert is a repeat and how past occurrences resolved. They also show who is oncall and the exact shift window, and they supply page counts and ack/resolve times for the handoff, the report posted at a rotation change. Without these connections, the plugin's skills ask for pastes and links.